**`read_console` and `read_network`**

`read_console` and `read_network` are member tools of the Claude API's browser use tool (`browser_toolset_20260801`) that return console entries and network entries to Claude. Because the developer's application runs every call against its own browser automation, both members are bounded by that automation in two ways. They report only what it is able to capture, and their coverage starts at the moment it attached to the tab. Console or network activity from before that point isn't included.